**Q: My script retries every failed Claude Doc or Claude Sheet export forever. Which errors should make it give up?**

Two `422` codes from the Compliance API's Download Code Artifact Content endpoint (`GET /v1/compliance/apps/code/artifacts/{artifact_id}/content`) concern the Doc or Sheet itself.

`document_too_large` means that the Claude Doc's or Claude Sheet's export is over 16 MiB. Do not retry it.

`document_unavailable` means that there is nothing to export. For a Doc, Claude Docs has no document it can export, for example because the Doc has no text tab or is in the trash. For a Sheet, nothing can be returned as an .xlsx file, for example because the Sheet is in the trash. Retrying will not help unless that condition changes.